**On-call runbook: cache hits drop in the tutoring service on Claude Opus 4.5**

*Scope.* The tutoring service calls the Claude Messages API with extended thinking, the deprecated mode set by `thinking.type: "enabled"` and a `budget_tokens` value. It also relies on prompt caching across multi-turn lessons. Follow these steps when cached messages start to miss.

**Step 1. Compare budgets across turns of one lesson.** Pull consecutive requests from a single conversation and look at `budget_tokens`. If the value differs from one request to the next, that explains the misses, since a budget change invalidates the match on cached messages. Restore one budget per conversation.

**Step 2. Look for a new pre-warming job.** Cache pre-warming sends a request with `max_tokens` set to 0. Such a request can't have a thinking budget, so pre-warming doesn't work with extended thinking. Do not add it as a remedy, and remove it if someone has.

**Step 3. Decide whether the chosen budget suits the lesson type.** People usually vary the budget because one value felt wrong. Pick the value when the conversation begins: near 1,024 tokens for short drills, and 16,000 or more for complex proof work. Keep it below `max_tokens`. A higher number permits more reasoning, but the gains shrink while latency rises.

**Step 4. Check actual use before changing the default.** The response field `usage.output_tokens_details.thinking_tokens` shows how many tokens Claude Opus 4.5 spent thinking. The budget is only a target, so this count can be far lower than `budget_tokens`. Review it alongside answer quality, then apply any new budget to new conversations only.